**Missing sections and disabled controls in Claude Enterprise Organization settings**

A Claude Enterprise member may open Organization settings and find just a few sections, some of them with controls that can't be used. Both effects are expected for someone whose administrative access comes through a custom role. Hidden sections are those the role doesn't cover, while read-only pages with disabled controls mean the member was given view access. What determines each case is the set of admin permissions configured on the custom role.